A support engineer set Claude to post a summary at 9am, and it arrived at an hour when nobody on his team was at a desk. His schedule said only "9am".

The `templates/routines.md` file in Anthropic's oncall-kit repository warns about this. A routine, meaning a standing instruction pasted into the incident channel, defaults to UTC when its schedule names no timezone. The template says to include a timezone in every schedule and gives the form "9am {{TZ}}", where `{{TZ}}` is a placeholder for the team's own timezone. The weekly handoff routine shows the pattern:

```
@Claude every {{Monday at 8am {{TZ}}}}, run the handoff skill from the repo
for the past week and post the result here.
```

He edits his routine to put the timezone right after the hour, then checks the channel's other schedules for the same gap.